An existing Claude integration that assigns a fixed number of tokens to reasoning can't carry that number into adaptive thinking, the mode in which Claude chooses its own amount of reasoning per request. No fixed budget exists in this mode; effort and prompt guidance are the ways to steer it. The parameter that adaptive thinking doesn't take is `budget_tokens`, and the extended thinking migration is the path for code that still sets it.